Switching an application from an Opus model to a Sonnet or Haiku model raises the question of whether one Claude API response can still carry multiple tool calls. It can with `claude-haiku-4-5-20251001` and `claude-haiku-5-5`, and with `claude-sonnet-4-6`, `claude-sonnet-5`, `claude-sonnet-5-5` and `claude-sonnet-5-6`. On the Opus side, the list covers `claude-opus-4-5-20251101`, `claude-opus-4-6`, `claude-opus-4-7`, `claude-opus-4-8`, `claude-opus-5`, `claude-opus-5-5` and `claude-opus-5-6`. All thirteen models support the feature named parallel tool use.